**Extended batch output is unavailable on Claude Opus 5.6**

Batch requests to Claude Opus 5.6 must stay within the standard output limit. Setting `max_tokens` (`MaxTokens` in the C# and Go SDKs, `maxTokens` in the Java and PHP SDKs) above that limit causes an error. Batch jobs written for Claude Opus 5.5 may use higher values, because a beta header lifts the batch output limit on that model. That header, which does nothing on Claude Opus 5.6, is `output-300k-2026-03-24`.